Retrieve API Key is an endpoint of Anthropic's Admin API that returns information about a single API key in the organization, looked up by the key's ID:

```
GET /v1/organizations/api_keys/{api_key_id}
```

The call requires an Admin API key and is intended for programmatic key management. Its response never includes the secret value of the key being looked up.